An engineering manager is planning a customer-facing assistant and keeps asking whether a single model should do every job, from planning through quick replies. J.Crew's Style Advisor, the AI stylist it launched on JCrew.com on November 12, 2026, shows another arrangement. J.Crew's team built it with Claude Code and used multiple Claude models, ranging from Fable to Haiku, with each one matched to the work it does best. Claude Fable 5.1 was used for planning and Claude Opus 5.5 for the prototype, while Claude Sonnet 5.5 and Claude Haiku 5.5 run the conversations. The manager can read the project as an example of splitting work across models by task.